**Opting in to server logs in MCP 2026-07-28**

Receiving server log messages is opt-in for a client under version 2026-07-28 of the Model Context Protocol (MCP). The logs are delivered through the `notifications/message` notification, which that protocol version also deprecates. A client that still wants them signals this in the metadata of a request, the field named `_meta`. The entry it sets there is `"io.modelcontextprotocol/logLevel"`.